`slide-templates.md`, the content mapping reference for the pitch-deck skill in Anthropic's anthropics/financial-services repository, lists data rules for competitive landscape slides. Every competitor found in the input data should appear on the slide. Feature comparisons should use consistent criteria, and financial figures should come from comparable periods, with a verification question asking whether they share the same time period. The use of the ✓ and × symbols should be both consistent and accurate.